The ppt-template-creator skill in Anthropic's anthropics/financial-services repository names four key measurements to document while analyzing a PowerPoint template. The first is the title position, meaning where the title placeholder sits. The second is the location of the subtitle or description line. Third come the footer placeholders, where footers and sources appear. The fourth is the content area, defined as the space between the subtitle and the footer.